Order of operations matters when you bring up a worker that serves custom tools from a self-hosted sandbox in Claude Managed Agents (beta): make the working directory, then start the process. The Python call below expects `/workspace` to be there already. The path to prepare is whichever one you pass to `EnvironmentWorker` as `workdir`.

```python
await EnvironmentWorker(
    client,
    environment_id=environment_id,
    environment_key=environment_key,
    workdir="/workspace",
    tools=lambda env: [*beta_agent_toolset_20260401(env), get_order_status],
).run()
```